Priya builds a meal-planning app on the Claude API, and each subscriber has a user profile on the Anthropic side. A subscriber has just tapped "close my account," and Priya's cleanup job removes the database rows but leaves that profile in place.

The Delete User Profile endpoint, listed in the beta part of the Claude API reference, covers this case. An end customer closing their account is the example use given for it. The request is an HTTP DELETE to `/v1/user_profiles/{user_profile_id}`, with the profile's `uprof_...` ID in the path:

```bash
curl https://api.anthropic.com/v1/user_profiles/$USER_PROFILE_ID \
    -X DELETE \
    -H 'anthropic-version: 2026-10-21' \
    -H "Authorization: Bearer $ANTHROPIC_API_KEY"
```

Order matters. Priya's app should first stop sending that profile's ID, and only afterward make the delete call.